**Q: My understanding is that if we use an API key for Azure AI Foundry with the Claude Office add-in, we can skip Azure admin consent. Is that correct?**

That's correct, with one condition. According to the `claude-for-msft-365-install` setup guide, key-based Foundry auth (`azure_resource_name` plus `azure_api_key`) needs no admin consent unless you also opt into per-user config, meaning values delivered to individual users through extension attributes or a bootstrap endpoint.

The keyless option is different. When each user signs in to Foundry with their own Entra identity instead of a shared resource key, admin consent on the Cognitive Services permission is always needed. The setup wizard handles consent in Step 2.